**The second bucket setting isn't on the page**

A missing selector for Transcripts and Safety Cases is a reason to stop on Claude Models on Google Cloud (Anthropic managed): reach your Anthropic account team before saving, because a save there fails without a bucket under that setting. The selector belongs to the Claude Console's Data retention page for the workspace, where you first pick the **Enterprise Frontier Safeguards** card (EFS is in beta) and your Google Cloud Storage bucket under **Sealed Safety Data storage**. Its label, when shown, is **Safety Case and Transcript storage**, and you fill it in before saving.